Factory serves enterprise customers with its Droids, the Claude-powered AI systems that automate tasks across the software development lifecycle. According to Anthropic's case study on the company, the organizations Factory typically works with have hundreds to thousands of engineers. Products offered to these customers include the Review Droid for code review and the Code Droid for implementing tickets.